In Anthropic's Claude for Manufacturing plugin, the customer-inquiry-intake skill defines "missing" and "ambiguous" by what happened, what is needed, who resolves it and how long it takes. A missing field is one nobody stated. It needs a question to the customer, the customer resolves it, and it takes a reply. An ambiguous field is one on which two sources disagree. It needs a decision, usually by the estimator, is resolved in-house, sometimes after asking the customer, and often takes minutes.